**Q: My Zoom Video SDK app on Linux fails with "undefined reference to `CreateZoomVideoSDKObj'". That means I forgot a header, right?**

No, this is a linker error, and the cause is a library that was not linked. According to the "Common Build Errors" page in the Zoom plugin, a partner-built Claude plugin in Anthropic's knowledge-work-plugins repository, the message appears when the build does not link `libvideosdk.so`, the Video SDK's shared library.

The plugin's fix is two lines of CMake. The first points the linker at the SDK's library folder, and the second links the project against `videosdk`:

```cmake
link_directories(${CMAKE_SOURCE_DIR}/lib/zoom_video_sdk)
target_link_libraries(${PROJECT_NAME} videosdk)
```